**Answers from memory when a search tool is available**

An assistant that has a search or retrieval tool yet answers without calling it may be showing a known behavior of Claude Fable 5.1 at `low` effort, where it searches less often than Claude Fable 5 does. Moving the whole conversation to a higher effort level is not always needed. Sometimes the easiest remedy is changing effort mid-conversation: increase the level on the affected turns alone and leave the other turns at `low`.